A university lab runs Intel Macs, Arm64 Windows laptops and a few Ubuntu workstations. Its technician, Marek, wants to know which machines can run Claude Desktop on third-party (3P), the standard app plus a managed configuration for third-party inference. He cares about tasks, in which Claude works with files and tools on the device. Running tasks with all their tools takes one of these platforms:

| Platform | Operating system | CPU | Installer |
| - | - | - | - |
| macOS | macOS 14 (Sonoma) or later | Apple silicon or Intel (x64) | `.dmg` or `.pkg` |
| Windows | Windows 10 build 19041 (version 2004) or later, including Windows 11 | x64 or Arm64 | `.msix` |
| Linux (beta) | Ubuntu 22.04 or later, or Debian 12 or later | x64 or Arm64 | `.deb` |

Marek's Intel Macs qualify on macOS 14, but a workstation still on Ubuntu 20.04 needs an upgrade first.